**What do I get back from `messages.create()` once I set `stream: true`, and am I stuck reading it to the end?**

With the Anthropic TypeScript SDK, the awaited call yields a stream of events delivered as Server-Sent Events (SSE). You loop over it with `for await`, and every event carries a `type` property. You can leave early in two ways: `break` out of the loop, or call `stream.controller.abort()`.

```typescript
const client = new Anthropic();

const stream = await client.messages.create({
  max_tokens: 1024,
  messages: [{ role: "user", content: "List some rivers" }],
  model: "claude-opus-5-6",
  stream: true
});

let seen = 0;
for await (const messageStreamEvent of stream) {
  console.log(messageStreamEvent.type);
  if (++seen === 5) break;
}
```

This example cancels the stream after five events. Remember the `await` before `create`.